Freeing clinical reviewers for complex cases, producing structured documentation for review processes, and making decisions consistent and auditable are the three benefits Anthropic's README claims for one of its healthcare skills. The intended users are payer organizations in health insurance, namely Medicare Advantage, Commercial, and Medicaid MCOs. That skill is the Prior Authorization Review Skill, a Claude Code skill in the Claude for Healthcare plugin that handles payer review of prior authorization requests.